Get Activity Summaries (`GET /v1/organizations/analytics/summaries`), a beta Claude API endpoint, includes prefixed active user counts in every daily entry. The prefixes are `chat_`, `cowork_`, `chat_cowork_unified_`, `claude_code_`, `claude_design_`, `claude_tag_`, `office_agent_` and `science_`, and each has a daily, a weekly and a monthly field, such as `claude_code_weekly_active_user_count`. Entries also contain `science_entitled_user_count`. The endpoint is available on Claude Enterprise plans and requires the `read:analytics` scope.